**Briefing: Claude Fable 5.2's role in Netomi's advance reasoning**

*Subject.* Netomi sells ADX Studio, its Agentic Digital Experience (ADX) product, which adapts a brand's site to each customer as they browse. The claims below come from Puneet Mehta, Netomi's Founder and CEO, in a customer Q&A published on claude.com.

*Where the model is used.* Mehta said Claude Fable 5.2 was among the models Netomi used for primed reasoning, the company's term for working through much of a brand's complexity before customers arrive. His wording makes Fable 5.2 one of several models doing this job.

*Where the output goes.* Conclusions from that advance work are kept in the digital world model. This is a structured graph covering four kinds of things belonging to a brand (products, content, policies, and actions) plus the relationships that link them. Its purpose is to let each page and each interaction be understood against the whole brand.

*How often the work runs.* Mehta's example was a brand with about 4,000 products. For that brand the reasoning happens once, and it happens again when a new product comes in.

*Reported result.* Mehta credits the outcome to three technologies acting together: the stream-based agentic runtime, which interprets a visit as it happens, the digital world model, and primed reasoning. He reports two figures for the combination.

- **Speed:** adaptations of the digital experience are sub-second.
- **Cost:** less than 10% of what it would cost to run the full website through a frontier model live.

Both figures are Netomi's own, and they describe the three technologies as a whole.